Hand-written HTTP wrappers have piled up at a bowling-league management company. A C# scoring service has one, a PHP members' site has another, and both send requests to Claude on Azure for weekly recaps. The developer who inherited them wants maintained libraries in their place.

Anthropic's client SDKs support Claude in Microsoft Foundry, which provides Claude models through Azure-native endpoints, by way of a platform-specific package or client class. C# has a package named for Foundry:

```bash
dotnet add package Anthropic.Foundry
```

PHP installs the Anthropic SDK with Composer, and the same command brings in Guzzle 7 alongside it:

```bash
composer require "anthropic-ai/sdk" "guzzlehttp/guzzle:^7"
```

The C# project gains `Anthropic.Foundry`. The PHP project gains two requirements, `anthropic-ai/sdk` and `guzzlehttp/guzzle` with the constraint `^7`.